**Q: I'm calling the Claude API from Java and `client.messages().create(params)` hands me a `Message`. That's nice, but I want to see the status code and response headers. How do I get at them?**

Insert `withRawResponse()` before the HTTP method call. In the Anthropic Java SDK, that prefix works on any such call and gives access to headers, the status code, and the raw body. For message creation, the return type becomes `HttpResponseFor<Message>`. Its `statusCode()` method returns an `int`, and `headers()` returns a `Headers` object. Both types live in `com.anthropic.core.http`.

```java
import com.anthropic.core.http.Headers;
import com.anthropic.core.http.HttpResponseFor;
import com.anthropic.models.messages.Message;

HttpResponseFor<Message> message = client.messages().withRawResponse().create(params);

int statusCode = message.statusCode();
Headers headers = message.headers();
```

Here `client` is an `AnthropicClient` and `params` is a `MessageCreateParams`.